**Troubleshooting: "The install ran, but where is my MCP tunnel?"**

*Applies to:* MCP tunnels on Claude Platform (research preview), installed with Helm chart 2.1.0 using programmatic access and an empty `tunnel.id`. In this mode the chart's setup component signs in through a Workload Identity Federation rule and creates the tunnel.

**Check 1: did `helm install` report a hook error?** The hook is the setup component's pre-install Job. If it failed, go to the troubleshooting topic on setup component authentication failures. One thing to compare is the audience: the chart defaults to `api.anthropic.com`, the Console's rule form suggests `https://api.anthropic.com`, and the two have to match byte for byte.

**Check 2: which workspace received the tunnel?** It is the one your federation rule targets. Without `api.wif.workspaceId` in `values.yaml`, that is the organization's default workspace. For a non-default workspace, set that key and make the rule's service account a member of the workspace.

**Check 3: is the Claude Console showing that workspace?** Open `platform.claude.com/workspaces/default/resources/mcp-tunnels`, the MCP tunnels page, and use the workspace picker in the sidebar to choose the workspace that holds the tunnel. From there, open the tunnel's detail page, which displays its domain.

**Check 4: do you only need the domain?** The cluster has it too. The setup component stores it in the `mcp-tunnel` Secret under `tunnel-domain`:

```bash
kubectl -n mcp-tunnel get secret mcp-tunnel \
  -o jsonpath='{.data.tunnel-domain}' | base64 -d
```

The printed value is what verification requires. Put it into `https://<route>.<your-tunnel-domain>/<path>`, where `<route>` is a key from `gateway.config.routes` and `<path>` is where the MCP server serves, and use that URL in a Managed Agent session or a Messages API request.